Fetching a single PagerDuty incident depends on choosing the right one of two identifiers. An incident has both an `incident_number` and an alphanumeric ID of the form `Q...`. According to the pagerduty-api skill in Anthropic's claude-tag-plugins repository, the alphanumeric ID, not the number, is the value to place in the path of `GET /incidents/{id}`.